Claude Cowork can extract relevant information and figures from dense industry reports, analyst filings, and market research documents, producing clean context for Claude's analysis, according to Anthropic's "The Founder's Playbook: Building an AI-Native Startup." The guide's related Idea stage exercise is to build TAM/SAM/SOM market-size models from publicly available data and pressure-test their assumptions. Founders should also identify whether the market is expanding, consolidating, or mature, and map who holds budget, who influences decisions, and whether those are the same person.